`PreToolUse` hooks that come from plugins or from non-managed settings files run late in Claude Code's order: they fire after the last mod. A mod is a plugin that runs code inside Claude Code and can answer a tool call itself. When one does, the tool is never executed, and these `PreToolUse` hooks are not executed either. Hooks of the same type in managed settings differ, because they run before any mod's `tool.call` hook.